A tooling engineer changed how his Claude Code sessions authenticate to GitHub, and startup went from nearly instant to a noticeable wait while every file is written out again. The logs show no new clone.

He enabled `--use-anthropic-git-proxy` on the runners of a Claude Code self-hosted environment (public beta on Team and Enterprise plans); runners execute cloud sessions inside your network, and the flag is an option when all of a session's repositories are on github.com. With it, the runner sanitizes the clone's `.git/` before each session. It keeps the object store and shallow state but deletes the index. Without an index, each session starts with a full working-tree checkout instead of a near-instant reset.

His pre-warmed clone still helps, since the runner fetches into the existing clone and doesn't clone again. Pre-warming submodules, however, isn't supported under the proxy.